With no options passed, the Claude Code Agent demo deploys with 2048 CPU units (1024 units = 1 vCPU), 8192 MB of memory, seven days of CloudWatch log retention and no Spot instances, under the prefix `claude-code` in the `dev` environment. The settings behind those defaults are `cpu`, `memory`, `logRetentionDays`, `useFargateSpot` (`false`), `projectName` and `environment` (dev/staging/prod). Each is overridden with the `-c` flag:

```bash
cdk deploy -c environment=staging -c cpu=2048 -c memory=8192
```

They belong to the AWS CDK stack in the archived repository anthropics/riv2025-long-horizon-coding-agent-demo.